A storage administrator renamed several StorageClasses during a migration and wants to catch stale names before agent sessions ask for disks.

The preflight checks of `cma-dispatcher`, which provisions a Kubernetes sandbox for each CMA session, include a storage check that differs by path. On the claim path (`-claim-mode sandbox_claim`), each volume claim template's StorageClass, or the cluster default, has to exist. `Retain` produces a warning.

On the direct path (`-claim-mode direct`), the check looks at what backs `/workspace`. When the template defines no `workspace` volume and a workspace claim size is configured, the claim's StorageClass or the cluster default must exist, and `Retain` is again a warning. When there is neither a template volume nor a claim size, a warning says that an emptyDir backs `/workspace` and that a suspend discards it.